Every Monday, the product managers at Tomás's language-learning startup paste Amplitude screenshots into a thread and ask an analyst to update the activation dashboard by hand. Tomás, the organization's admin, would like Claude to make those updates.

Claude Tag's Amplitude connector can do this through Amplitude sign-in, which gives Claude Amplitude's MCP tools for creating and editing content. The route works for organizations in Amplitude's US data center. To open the connect form, Tomás follows these steps:

1. Go to **Organization settings > Claude Tag > Claude's connectors**.
2. Click **Add** and select **Amplitude**.
3. Select **Sign in to Amplitude as Claude**, since **Paste an API key** is selected to start.
4. Click **Continue to Amplitude**.

Before going further, he should have a dedicated Amplitude user ready, because the sign-in should not use his own account.